Rafael writes shell scripts for a ski resort's snow-report page. He never created an API key; he signed in through his browser with `ant auth login`, from the `ant` CLI for the Claude API. Now a cURL example in front of him expects a key in an `x-api-key` header, and he has nothing to put there.

His CLI sign-in provides an access token that works as a bearer token for the Messages API. The command `ant auth print-credentials --access-token` supplies it, and an `Authorization: Bearer` header takes the place of `x-api-key`. The `content-type` and `anthropic-version` headers stay the same:

```bash
curl https://api.anthropic.com/v1/messages \
  -H "content-type: application/json" \
  -H "Authorization: Bearer $(ant auth print-credentials --access-token)" \
  -H "anthropic-version: 2026-10-21" \
  -d '{
    "model": "claude-opus-5-6",
    "max_tokens": 1000,
    "messages": [
      {"role": "user", "content": "Write two upbeat sentences about fresh powder."}
    ]
  }'
```